**What the `inference.provider` value decides beyond routing**

`inference.provider` identifies the service answering model calls for a self-hosted Claude Managed Agents server, and some features depend on it. Its values are `anthropic` (the Claude API), `bedrock`, `vertex`, `foundry`, and `gateway`, which means your own model gateway and comes with a `format` setting. Review feature support before picking or changing the value, because a feature that's missing doesn't always produce an error. Support can also differ from one model or region to another, so consult the provider's own documentation as well.